`kubectl -n mcp-tunnel describe pod <pod>` is the fallback for a stalled Helm rollout of a Claude Enterprise MCP tunnel. Diagnosis starts from the status of a new pod. Several statuses, such as `Pending` and `CrashLoopBackOff`, have fixes of their own. For any status without one, correct what the command names and then apply the change. Act immediately, because the old pods serve only until they restart. Replace `mcp-tunnel` if the install has another name. On research preview tunnels, this requires release 3.0.0 or later.